**Room in the context window for a long research session**

A market-research agent built on the Claude API holds very long conversations. Its developer, Tomás, tracks the remaining space by adding up input tokens. He recently let Claude pause while slow report jobs finish, and he wants to know whether his sum still captures everything.

The pause comes from the wait tool, part of async tools, which gives Claude a way to wait for a slow call's result. It is declared in `tools`:

```json
{ "type": "wait_20261101", "name": "wait" }
```

With this entry present, the API might add a short paragraph to the system prompt. The paragraph is not counted as input tokens, yet it occupies some of the context window. A tally based on input tokens therefore leaves it out, and Tomás should keep a little margin. He doesn't write or parse the paragraph.